**For a unit test, I want to check that my extra header really ended up on a `MessageCreateParams` object. Does the Anthropic Java SDK let me read those undocumented extras back after `build()`?**

Yes. The built params object has three accessors, each starting with an underscore, that match the three builder methods for undocumented parameters:

- `_additionalHeaders()` returns what you set with `putAdditionalHeader()`.
- `_additionalQueryParams()` covers values from `putAdditionalQueryParam()`.
- `_additionalBodyProperties()` holds the entries from `putAdditionalBodyProperty()`.

If your code called `.putAdditionalHeader("Secret-Header", "42")` on the builder, your test can call `_additionalHeaders()` on the resulting `MessageCreateParams` to inspect it. The `putAdditional` methods belong to the builder, and the underscore accessors belong to the object that `build()` returns.